A developer at an online furniture retailer has a starter service that approves every employee Claude request, and the connection test passed. A teammate then posts a hand-written JSON body to the same public URL and gets `{"action": "allow"}` back, with nothing checking who sent it.

That is how the minimal server for Inference hooks behaves. Inference hooks, available only to Claude Enterprise organizations, have Anthropic call your AI security server for an allow or deny verdict on each governed request. An allow-everything server reads the body and approves it, so it accepts every request, including unsigned ones. It is suited to getting a first round trip. Before the retailer enforces, the developer should add signature verification. Once the organization has a signing secret, requests from Anthropic carry `webhook-*` signature headers, and those are what the server verifies.